`tool_use_id` is the field that links a result to the bash call it answers on the Claude API. For every bash `tool_use` block in a response, build exactly one `tool_result` whose `tool_use_id` is that block's `id` and whose `content` is the outcome. Gather them in a list and send the whole list in the next `user` message. In Python, where `content` is the `tool_use` block:

```python
tool_results.append(
    {"type": "tool_result", "tool_use_id": content.id, "content": result}
)
```